Dynamic filtering is a capability of the Claude Platform web fetch tool in `web_fetch_20260209` and later versions. With it, Claude can write and run code that filters a fetched webpage or PDF before the content reaches the context window, keeping the relevant information and discarding the rest. Token consumption drops while response quality is maintained. Dynamic filtering is available with Claude 4.6 and later models and with Claude Mythos Preview.